Diego is coding a small indicator light for a code-review agent's background job: on while it works, off while it rests. His logic assumes that every job begins active and must wake up before ending, and some jobs break it.

For workflow runs in the beta Claude Managed Agents API (background work that a session's agent starts), two events drive the light. `workflow_run.status_running` is emitted when the run starts to execute and each time it resumes after being idle. `workflow_run.status_idle` is emitted each time the run goes idle, whatever the cause.

Both of his assumptions fail. A run that starts idle emits `workflow_run.status_idle` first. A run that ends while idle emits no `workflow_run.status_running` between that idle event and `workflow_run.status_ended`. His state handling must accept an idle start and a direct move from idle to ended.